An airline ground-crew app is moving to a different cloud, and its engineer wonders whether the exchange where Claude requests a lookup and then answers will still be available after the move. That exchange is the Messages API tool loop with thinking, in which a response carries a `thinking` block and a `tool_use` call, and the app returns a `tool_result` in a second request. It is stable on seven platforms:

- Claude API
- Claude Platform on AWS
- Amazon Bedrock
- Amazon Bedrock (bedrock-runtime)
- Microsoft Foundry
- Claude Models on Google Cloud (Anthropic managed)
- Claude Models on Google Cloud (Google managed)

Amazon Bedrock and its bedrock-runtime variant are listed separately, as are the two Google Cloud offerings, and each carries the stable status. The engineer can match the destination against this list before scheduling the migration.